**I've been reading through the Model Builder managed-agent setup, and my understanding is that only one worker is given the `Write` tool, and it has no data connectors. Have I got that right?**

That's correct. In the Model Builder managed-agent template in anthropics/financial-services, the `builder` leaf worker is the sole holder of the `Write` tool among the template's three workers. Its full tool list is `Read`, `Write`, `Edit` and a sandboxed `Bash`, and it has no connectors. It writes the financial model to `./out/model.xlsx`. The other two workers, `data-puller` and `auditor`, have just `Read` and `Grep`, and the read-only CapIQ and Daloopa connectors belong to `data-puller`.